# Timeline of One Invocation in Claude Managed Agents

What happens, and in what order, each time an application starts a conversational or Outcome agent? The Python SDK sequence below assumes that setup is finished.

**Before any run.** The agent and environment IDs were copied once out of `claude-lock.json`, the lockfile written by `ant apply`. Entries such as `resources["./agents/<name>.md"].id` are keyed by the paths that the plan printed. From then on the IDs live in the app's config or env vars (a scheduled agent's deployment ID does too), and the app never reads the lockfile.

**T0: load IDs.** No agent is created here. Calling `agents.create()` unguarded next to `sessions.create()` yields a fresh agent per run, the number one anti-pattern. One-file scripts put creation under `if not os.getenv("AGENT_ID"):`.

**T1: create the session.**

```python
session = sessions.create(
    agent=AGENT_ID,
    environment_id=ENV_ID,
    async_tools={"type": "enabled"},
    resources=[...],
    vault_ids=[...],
)
print(f"https://platform.claude.com/workspaces/default/agents/sessions/{session.id}")
```

The printed Console link lets a person watch live. The workspace slug goes where `default` stands. A 400 can appear at this point if `limited` networking blocks an MCP server host that the agent uses.

**T2: probe, conditionally.** Success at T1 says nothing about credentials or about hosts that the sandbox contacts only at run time, because those problems surface on first use. When the job relies on MCP servers, credentials or locked-down hosts, the app sends one inexpensive turn, such as "Confirm you can reach the issue tracker and list 1-2 items; don't start the task", and verifies the reply. A job without external dependencies moves straight on.

**T3: run the task.** The event stream is opened first, the kickoff is sent second, and the loop then reads events until the session stops.